Kenji is writing the step that asks his VM's identity provider for a token, part of deploying a climbing gym's route-setting tracker. The request has an audience field, and he is tempted to type in the project's name.

The value isn't free-form. With programmatic access to MCP tunnels on Claude Platform (research preview), the setup component authenticates through Workload Identity Federation using `ANTHROPIC_IDENTITY_TOKEN`, an OIDC JWT issued by the host's identity provider. The federation rule (`fdrl_...`) has an audience, and it must match the audience requested when the token is minted. Kenji looks up what his rule specifies and requests exactly that.

Two other items have to be in place: the issuer must be registered, and the rule's subject must be set. With those done, he sets `ANTHROPIC_IDENTITY_TOKEN` to the minted JWT and runs `docker compose run --rm setup`.